Terraform 1.11 is the minimum version to use with the Anthropic Terraform provider (`anthropics/anthropic`, in beta). Write-only secrets are the feature that needs it, so run 1.11 or any later release. Alongside that version choice, the project's lock file, `.terraform.lock.hcl`, should be committed with the rest of the configuration.